**When a user adding my connector in Claude picks "Use a different login," I expected `idp_hint` to arrive with some other value. Which value should I match on?**

There is no other value to match. **Use a different login** leaves the parameter out of Claude's request entirely. Only **Continue with Claude** adds it, and it looks like this at your authorization endpoint:

```text
https://auth.example.com/authorize?response_type=code&client_id=CLAUDE_CLIENT_ID&...&idp_hint=claude
```

`CLAUDE_CLIENT_ID` here is the client ID that your server uses for Claude, not the client ID of your OAuth app in the Claude Console.

Check whether `idp_hint=claude` is present. When it is, Claude is asking your authorization server to sign the person in with Claude and skip your login form. Signing in with Claude is a Beta Service, so parameters such as this one can change during the beta.